**When to use the Raw Data Pipe**

The Raw Data Pipe, the Zoom Video SDK for Windows mechanism that delivers raw YUV420 frames to the application, suits a specific set of jobs. The Windows Video SDK skill in the partner-built Zoom plugin for Claude names five of them:

- adding video filters or effects
- recording to custom formats
- computer vision processing
- custom compositing
- streaming to non-standard outputs

For standard applications the same skill recommends the Canvas API, where the SDK renders straight into a window.